Safety-focused Clio is a different version of Clio, Anthropic's usage analysis system, and Anthropic uses it to improve its safety systems. Results from safety-focused Clio runs can be linked back to individual accounts. Anthropic has put strict access controls in place for these results, limiting who can view them to a small number of authorized staff.